# Annotated Diff: One Helper File Ported to `anthropic` Python SDK 1.x

The file below holds utilities shared by synchronous and asynchronous callers. In each function, `raw` is the result of a call made through `.with_raw_response`, the SDK's raw-response interface.

```diff
 def body_text(raw):
-    return raw.text
+    return raw.text()

 def body_bytes(raw):
-    return raw.content
+    return raw.read()

 async def body_text_async(raw):
-    return raw.text
+    return await raw.text()

 async def parsed_async(raw):
-    return raw.parse()
+    return await raw.parse()

 def trace_headers(token: bytes):
-    return {"X-Trace": token}
+    return {"X-Trace": token.decode()}
```

**First two hunks.** On 1.x the attribute `.text` becomes the method `.text()`, and `.content` becomes `.read()`. The change applies to both clients. Any annotation that names `LegacyAPIResponse` has to be replaced as well.

**Async hunks.** When the raw response comes from the async client, four methods need `await`: `parse()`, `json()`, `text()` and `read()`.

**Last hunk.** A header value of type `bytes` raises an error on 1.x, and `.decode()` supplies a string in its place.

A utility file like this one is also worth searching for retired names. `BetaBase64PDFBlockParam` is now `BetaRequestDocumentBlockParam`, and `READ_MAX_BYTES` is now `DEFAULT_MAX_FILE_BYTES`. Bytes once passed as `body=` go to `content=`. References to `Transport`, `AsyncTransport` or `ProxiesTypes` switch to the names from `httpx2`, the HTTP library that 1.x uses. With 1.x installed, `pyright` or `mypy` reports nearly every missed call site as a type error.